**Q: Several of us disagree on how a regulation applies to our MCP deployments. Could the Financial Services Interest Group give an interpretation, or raise it with the regulator for us?**

Neither is something it does. The Financial Services Interest Group (FSIG) of the Model Context Protocol (MCP) community neither gives nor coordinates legal, regulatory or commercial advice. Legal interpretation is out of scope, which rules out your first request. Your second is ruled out as well, since the exclusion covers engagement with regulators or industry bodies on their behalf. Regulatory policy positions, procurement and commercial terms are excluded in the same way. Although FSIG's participants come from regulated financial institutions, the group's subject is shared MCP adoption and interoperability problems.